The developer of an appointment-scheduling app opens the Claude Console to turn on HIPAA readiness and can't find the control anywhere. Her company accepted its AWS deal a few hours earlier.

HIPAA readiness is available on Claude Platform on AWS, the Anthropic-operated offering billed through AWS Marketplace. The **HIPAA compliance** card can take a day or more to show up once the private offer is accepted, so the delay alone may explain it.

While waiting, she can confirm the three requirements. The organization needs an active private offer for Claude Platform on AWS. It must have no Zero Data Retention (ZDR) arrangement. And she must be signed in to the Claude Console with the Admin role. If any requirement isn't met, or the card still hasn't appeared, the next step is the company's Anthropic account representative or the Anthropic sales team.